A real estate office has an agent that fills in listing forms while a broker watches. The developer worries that pressing "No" on one prompt will crash the whole job, and is planning code to restart it from the beginning.

No restart is needed with the computer toolset, which is in beta in the Claude Python and TypeScript SDKs. Approval comes from `confirm`, a callable passed to the driver, the class that operates the desktop. It returns a boolean for each call. When `confirm` refuses, that call gets an error result and the run continues.

For a refused `type` call, Claude reads this text:

```
The user did not grant permission to run 'type'. Do not retry it unless the user asks you to.
```

The developer's approval function only has to return `False` in Python, or `false` in TypeScript, when the broker declines.